**Building a product-comparison agent in two calls (Python SDK, Claude Managed Agents beta)**

Suppose an analyst regularly asks for comparisons of several database products. Each product can be researched independently, which suits a multiagent session: a lead agent plans, and a cheaper worker agent reads.

The worker is created first, because the lead's configuration needs its ID.

```python
worker = client.beta.agents.create(
    name="Web researcher",
    description="Fast, low-cost, read-only researcher. Give it one well-scoped question.",
    model="claude-haiku-5-5",
    system="Answer exactly the question you are given. Report concise findings with a source URL or file path for every claim.",
    tools=[{
        "type": "agent_toolset_20260401",
        "default_config": {"enabled": False, "permission_policy": {"type": "auto"}},
        "configs": [{"name": n, "enabled": True} for n in ("read", "glob", "grep", "web_fetch", "web_search")],
    }],
)
```

That `tools` value is an allowlist. `"enabled": False` in `default_config` turns the toolset off, and `configs` switches on five tools by name.

The second call creates the lead and references `worker.id`.

```python
lead = client.beta.agents.create(
    name="Research lead",
    description="Plans and synthesizes research.",
    model="claude-opus-5-6",
    system="Plan the work. Delegate each independent, reading-heavy question to Web researcher, one self-contained task per spawn, several in parallel. When there are more questions than a few spawns can cover, start a workflow run that gives each to Web researcher. Keep verification and the final synthesis for yourself.",
    tools=[{"type": "agent_toolset_20260401",
            "default_config": {"permission_policy": {"type": "auto"}},
            "configs": [{"name": n, "enabled": True} for n in ("web_fetch", "web_search")]}],
    multiagent={"type": "multiagent_20261001",
                "subagents": {"type": "enabled", "predefined_agents": [worker.id, {"type": "self"}],
                              "inline_agents": {"type": "disabled"}},
                "workflows": {"type": "enabled", "predefined_agents": [worker.id],
                              "inline_agents": {"type": "disabled"}}},
)
```

For a comparison of four products, the prompt points the lead toward parallel spawns of Web researcher, each a separate thread carrying one self-contained task. For a survey too large for a few spawns, it points toward a workflow run, the mechanism suited to work with many pieces. The worker's tokens are billed at its own model's rates.

An agent that answers questions one at a time should not use this design, since it has no independent pieces to delegate.